Months after fixing her team's Claude Code tool connections to an official list, Noor sees a data engineer using tools that appear nowhere on that list. The engineer explains that he installed a mod, and the mod brought the tools with it.

This is a known exception to `managed-mcp.json`, the file administrators deploy to take exclusive control of MCP servers. When a mod adds tools, Claude Code creates an MCP server for them, and that server is among those that can still load while the file is deployed. Editing the server list in `managed-mcp.json`, or even emptying it, does not remove it. To block the tools that users' mods add, Noor has to use a separate control and stop user-installed mods from loading.